Three network controls stand between a ferry operator's timetable MCP server and Claude in claude.ai: a strict firewall, an IP allowlist for the organization, and a forward proxy for outgoing traffic. The engineer needs to know which tickets to file.

For an MCP tunnel in Claude Enterprise, each control has its own step:

- **Firewall:** It must allow DNS and outbound connections on TCP 443 to the required hostnames.
- **IP allowlist:** An Owner adds the egress address of the deployment or of its forward proxy.
- **Forward proxy:** It is set up first, before the tunnel's Docker Compose setup.

The forward proxy step has two exceptions. The engineer skips it if it was already done for this install, or when following the "Add a host" procedure, which copies the first host's files. This is the operator's first install, so all three steps apply.